**Three self-hosted agents, three access tokens**

Picture three agents in self-hosted Claude Managed Agents that all need an MCP server guarded by an authorization server. Rather than providing a token yourself, you could, from December 9, 2026, have your server obtain an OAuth access token separately for every agent. The agents were then able to call the protected MCP server. This arrived as a beta under agent identity, and the feature is named workload authorization grants.